Before an interview takes place, there is scheduled interview context and prep material; afterward, there are AI-generated notes and a post-interview summary. Alongside these sit job descriptions for open positions and structured interview guides that set out questions and competencies. All of these count as hiring data that BrightHire can retrieve and analyze, as its Claude marketplace listing describes it.